**After migrating off the Claude Enterprise reports, my check for `product == "claude-tag"` never matches, though my filter still returns rows. Why?**

The spelling in responses changed. Legacy Claude Enterprise reports label Claude Tag usage as `product: "claude-tag"`, with a hyphen. The beta Usage and Cost Analytics API (`/v1/organizations/analytics/usage` and `/v1/organizations/analytics/cost`) labels it `product: "claude_tag"`, with an underscore.

Your filter keeps working because `products[]` in the new API accepts both forms: `products[]=claude-tag` and `products[]=claude_tag` are each valid. Only the returned value is fixed to the underscore spelling. Update comparisons, lookup tables and joins that read `product` from the response so that they expect `claude_tag`.